**`evaluated_permission` on a custom tool use event**

`evaluated_permission` can appear on `BetaManagedAgentsAgentCustomToolUseEvent`, the event that a Managed Agents session stream (beta Claude API) emits when the agent calls a custom tool. When the field is present, the client acts on it as soon as the event arrives:

- `allow`: run the tool and send `user.custom_tool_result`.
- `ask`: send `user.tool_confirmation`.
- `deny`: do not run the tool.

The client does not wait for `session.status_idle`. The session stays `running` while it has other work, so an idle event for this call can come much later, or never.